**Worked example: a deal room before and after BlueFlame AI**

Consider a small investment team that receives access to a private equity deal room, a large collection of documents about a potential deal. The scenario is illustrative, while the results come from Anthropic's case study of BlueFlame AI, whose platform is built on Claude.

**The starting position.** The team resembles the clients that BlueFlame CTO Ed Chu described: very sophisticated in finance and analytics, but often without an in-house development team. The deal room holds vast amounts of unstructured data, so the team needs an enterprise-grade tool that requires no technical expertise.

**Reading the documents.** Before, document analysis took more than 4 hours. With Claude, BlueFlame reduced that time to minutes.

**Looking across companies.** Analysis at institutional scale previously required a large technical department, which this team lacks. BlueFlame used Claude to bring such analysis within reach of small teams, and it automated the comparison of hundreds of companies simultaneously.

**Deciding what to ask.** The team knows what it wants from the data, yet it may not have thought of every useful question. COO Henry Lindemann said this is true of BlueFlame's clients, who "don't always know all the questions to ask." His description of BlueFlame's role was: "We help them discover both questions and answers."

**What changed.** The reading step got faster, but Lindemann held that saved time is only part of the change. The platform, he said, enables "analysis that was economically unfeasible before."